A department head in a university neuroscience unit has approved a technician's request to publish an image-segmentation skill, a saved pipeline that colleagues can run on their own data. She holds the Owner role in the unit's Claude Enterprise organization. Her plan was to email everyone and ask them to go and find the skill, but she would prefer that it simply be there for them.

The control she needs on Team and Enterprise plans is **Default access**. She goes to **Organization settings > Plugins** and finds the published copy, which is the one not marked **Member**. At the end of its row is a menu, where she selects **Default access**. Two choices follow: **Added by default** lets members turn the skill off, and **Required** keeps it on. The steps are the same for a member's published plugin.